Wei administers his organization's access to the Claude API and is scripting housekeeping in Go. His draft mints a new credential and then destroys the old one, but the compiler rejects both `New` and `Delete` on `client.Organization.APIKeys` as undefined.

Those two methods don't exist there. In the Anthropic Go SDK (anthropic-sdk-go), `client.Organization.APIKeys` offers exactly three. `Get` sends GET /v1/organizations/api_keys/{api_key_id}. `Update` sends POST to that same path with an `anthropic.OrganizationAPIKeyUpdateParams` body. `List` sends GET /v1/organizations/api_keys with an `anthropic.OrganizationAPIKeyListParams` query.

```go
// query is an anthropic.OrganizationAPIKeyListParams.
// body is an anthropic.OrganizationAPIKeyUpdateParams.
page, err := client.Organization.APIKeys.List(ctx, query)
key, err := client.Organization.APIKeys.Get(ctx, apiKeyID)
updated, err := client.Organization.APIKeys.Update(ctx, apiKeyID, body)
```

Both `Get` and `Update` return a `*anthropic.APIKey`, and `Get` needs only the context and the key's ID. Wei's script can list, read and update API keys through these methods.